**Two searchable sites, one blocked host, 50,000 tokens**

Four requirements can be met in a single Python SDK call to Claude Managed Agents (beta header `managed-agents-2026-04-01`): search only `docs.example.com` and `arxiv.org`, localize results to the US and the `America/Los_Angeles` time zone, never fetch from `ads.example.com`, and cap fetched content at 50,000 tokens. The first two belong on the `web_search` entry and the last two on the `web_fetch` entry, all passed to `client.beta.agents.create`. The closing loop prints the resulting configs.

```python
client = Anthropic()

search = {
    "name": "web_search",
    "allowed_domains": ["docs.example.com", "arxiv.org"],
    "user_location": {
        "type": "approximate",
        "country": "US",
        "timezone": "America/Los_Angeles",
    },
}
fetch = {
    "name": "web_fetch",
    "blocked_domains": ["ads.example.com"],
    "max_content_tokens": 50_000,
}

agent = client.beta.agents.create(
    name="Research Agent",
    model="claude-opus-5-6",
    tools=[{"type": "agent_toolset_20260401", "configs": [search, fetch]}],
)

for tool in agent.tools:
    if tool.type == "agent_toolset_20260401":
        print(json.dumps([config.to_dict() for config in tool.configs], indent=2))
```